After each run of a construction bid-comparison agent on Claude Fable 5.2, an estimator rewrites the handoff by hand so that the project owner can follow it. The developer would like to retire that chore.

Anthropic provides system prompt text for Claude Fable 5.2's final reports and handoffs. It begins this way:

```text
# Communicating clearly
Write for an intelligent but low-context reader. The person reading has not seen your tool calls, your reasoning or the files you opened, and may be switching in from other work.
```

The opening tells the model who is reading and what that person lacks. The block is meant to be adjusted to the product and its readers. Depending on the use case, a developer might add instructions about length or ask for specific details. Here, that could mean requesting each bidder's total and a half-page limit.